# Code review: telemetry setup for a Claude Code cloud environment

A teammate proposed this OpenTelemetry configuration for Claude Code cloud sessions in an Anthropic-hosted environment. The collector requires a token.

Environment variables:

```text
CLAUDE_CODE_ENABLE_TELEMETRY=1
OTEL_METRICS_EXPORTER=otlp
OTEL_EXPORTER_OTLP_PROTOCOL=http/json
OTEL_EXPORTER_OTLP_ENDPOINT=http://collector.example.com:4318
```

Setup script:

```bash
export OTEL_RESOURCE_ATTRIBUTES="department=engineering"
```

The proposal stores the token as a network secret on the environment.

**Comment 1: port.** Traffic to 4318 won't get out, as the session's network blocks ports such as 4317 and 4318. The collector needs an `https://` endpoint on port 443.

**Comment 2: token.** The network secret won't be attached. Claude Code's own telemetry export is one of the requests that never get it.

**Comment 3: location.** A collector with a credential calls for server-managed settings, and the whole export has to move, endpoint included. With a credential set there, Claude Code removes endpoint variables defined outside managed settings.

**Comment 4: custom attribute.** The `export` never reaches Claude Code. The setup script is a separate Bash script that runs before Claude Code launches, and its exported variables end with it. `OTEL_RESOURCE_ATTRIBUTES` belongs beside the other `OTEL_*` variables.

Revised version, in the server-managed `env` block:

```json
{
  "env": {
    "CLAUDE_CODE_ENABLE_TELEMETRY": "1",
    "OTEL_METRICS_EXPORTER": "otlp",
    "OTEL_EXPORTER_OTLP_PROTOCOL": "http/json",
    "OTEL_EXPORTER_OTLP_ENDPOINT": "https://collector.example.com:443",
    "OTEL_EXPORTER_OTLP_HEADERS": "Authorization=Bearer your-token",
    "OTEL_RESOURCE_ATTRIBUTES": "department=engineering"
  }
}
```

This version does not cover Claude Tag sessions, which server-managed settings don't configure.